Priya runs the help desk at a logistics firm. A dispatcher reports that Claude for Outlook sometimes asks permission partway through a task and sometimes never asks, and Priya wants to know whether that is a fault.

The firm's custom OpenTelemetry collector shows the pattern. Claude for M365 offers it to Claude Enterprise organizations and direct-provider deployments (Amazon Bedrock, Google Cloud Vertex AI, Microsoft Foundry, LLM gateway). On `agent.tool_execution` spans, `tool.accept_decision` `deferred` marks six tools that the add-in does not hold for approval before they start:

* `execute_office_js`, which runs a script Claude wrote, asks only if the script reaches a step needing approval, such as a document change in "Ask before edits" mode or a mailbox search the user has not yet allowed.
* `set_appointment_recurrence` and `update_writing_style` ask before they write.
* `store_blob`, `present_draft_email` and `present_draft_event` never ask.